**Q: When I get paged I go straight to the logs. I assume the triage runbook in Anthropic's "Ship Your First Managed Agent" workshop has the agent do the same?**

No. The `incident-triage-runbook` skill, which lives in the anthropics/cwc-workshops repository, begins with deploys. Its first step reads: "Pull deploys for the last 6h. Don't open the log first."

The agent therefore starts by collecting what shipped during the previous 6 hours on the workshop's fictional e-commerce stack. The log enters the procedure only at step four, where the agent greps it to confirm what a deploy's diff suggested. The runbook treats this sequence as a team convention and asks anyone who changes the order to say why in #sre.